**Q: What does ralph-loop's `stop-hook.sh` actually do with its state file?**

According to the plugin-settings skill in Anthropic's plugin-dev toolkit for Claude Code, the hook starts by checking whether `.claude/ralph-loop.local.md` exists. If the file is missing, the loop is not active and the script exits quickly.

When the file is present, `stop-hook.sh` does four things with it:

- It reads the iteration count and `max_iterations`.
- It extracts `completion_promise`, which is used for loop termination.
- It reads the markdown body of the file as the prompt to feed back.
- It updates the iteration count on each loop.

The `iteration`, `max_iterations` and `completion_promise` fields sit in the file's YAML frontmatter, the block between the `---` markers, and the prompt text follows that block.